**Platform Help (Medidata's MCP Connector for Claude)**

Platform Help is one of the two tools that Medidata's MCP Connector for Claude provides for Medidata users, the other being Predictive Site Ranking. It allows users to query Medidata's platform documentation for answers about the company's products. The connector's Claude marketplace listing gives three products as examples of what it covers: Rave EDC, Data Connect and Clinical Data Studio.